**Microsoft Purview labels on uploaded files**

Microsoft Purview sensitivity labels that a file carried at upload are reported by the Claude Compliance API, with one caveat: they come from unsigned text inside the file. They suit alerting, but they do not prove the file's classification. The answer takes the form Found, NotApplicable, Unreadable, NotChecked or null. It is returned by Get file metadata, `GET /v1/compliance/apps/chats/files/{claude_file_id}`, in the field named `purview_sensitivity_labels`.